**Q: Writing my first hook for after a model change in Claude Code. What JSON does it get?**

The event you want is `PostModelSwitch`, available from Claude Code v2.1.251, and it fires once the session's model has already changed. Its input carries the same fields that a `PreModelSwitch` hook gets before a switch: the common input fields plus `from_model`, `to_model`, `requested_model`, `source`, `context_tokens`, `prompt_cache_warm`, `cache_ttl`, `estimated_cache_write_usd` and `pricing`. You can tell the two events apart by `hook_event_name`, which reads `"PostModelSwitch"` here. The `source` field also has two extra possible values on this event, `"auto"` and `"resume"`. A command hook reads all of this as JSON on stdin, so parsing code written for `PreModelSwitch` input recognizes the same field names.